The Claude Enterprise sign-out request on the Admin API, `POST /v1/organizations/users/{user_id}/sign_out` (beta), sorts a member's OAuth tokens by whom they were issued for. Tokens issued for the organization making the call end. Tokens for any other organization stay valid until the request is sent in that organization, using that organization's own key. Tokens issued to the person's account, and not to an organization, are beyond this request entirely. The same `id` identifies the person in every organization.